**Does the search box on a Claude Managed Agents transcript only match words in messages? I want to hop through every use of one tool.**

It matches more than message text. In the Console session viewer (**Managed Agents** -> **Sessions**, Developers and Admins only), the **Filter events** box matches an event's ID, type, tool name or text. Type the tool's name and press Enter to step between matches. The transcript itself is grouped by model request and shows thinking, tool calls with their inputs and results, and streaming text. Watch the filter when exporting: copy and download-as-JSON include only the filtered events while a filter is active, so clear it first if you need the whole session.